# How to prepare Google Cloud before connecting BigQuery to Claude Desktop

These steps happen in Google Cloud. They produce the permissions and OAuth credentials that Claude Desktop, deployed on third-party inference, needs in order to reach Google's BigQuery MCP server.

1. **Enable the server and assign roles.** Go to the project that holds your BigQuery data and enable the BigQuery MCP server there. Give every user the **MCP Tool User** role (`roles/mcp.toolUser`), plus whichever BigQuery roles their queries require.

2. **Set up a consent screen if the project lacks one.** Open **APIs & Services → OAuth consent screen**. Pick the **Internal** user type if everyone belongs to your Google Workspace organization. If you pick **External**, list each user as a test user for as long as the app is in testing. Google blocks sign-in for anyone you leave off.

3. **Create the OAuth client.** Open **APIs & Services → Credentials**, then choose **Create credentials → OAuth client ID**. For the application type, select **Desktop app**.

4. **Copy both credentials.** Google displays the new client. Record the **Client ID**, which ends in `.apps.googleusercontent.com`, and the **Client secret**, which begins with `GOCSPX-`. The suffix and prefix let you check that each value is the right one before pasting it.

5. **Skip redirect URIs.** There is nothing to add here, since a Desktop-app client accepts loopback redirects automatically.

The Client ID and Client secret from step 4 go into the BigQuery server entry that Claude Desktop receives, whether you define it in the Enterprise Admin Console or through MDM or a bootstrap server.